**Finding the organization a chat belongs to**

Two values in a chat record from Anthropic's Compliance API point to the chat's organization. One is a UUID such as `abcdef01-2345-6789-abcd-ef0123456789`, and the other is an ID such as `org_abc123`. Only the second is deprecated. In the response of the Get chat messages endpoint (`GET /v1/compliance/apps/chats/{claude_chat_id}/messages`), the UUID is the field `organization_uuid`, and the deprecated ID is the field `organization_id`.